**`reply_mode` is not inherited**

`reply_mode` controls how Claude takes part in a Slack channel and accepts a reply mode object. Unlike the other five settings of the Claude Tag API (beta, Claude Enterprise only), it draws nothing from broader levels: only the channel's own value applies. For a channel that stores no reply mode, the value is `null`. The setting also has its own rules when it is sent as `null`. SDK names are `replyMode` in Java and PHP and `ReplyMode` in C# and Go.